**List Spend Limit Increase Requests**

List Spend Limit Increase Requests is a beta organization endpoint of the Claude API that returns an organization's spend limit increase requests. The results are ordered with the most recent request first. It uses the `GET` method on the resource's base path and, unlike the get, approve and deny endpoints of the same resource, needs no request ID in the path.

```
GET /v1/organizations/spend_limit_increase_requests
```